After two hours with Claude Code on a newsletter signup form, Yuki is moving to an unrelated job: the image gallery on the same museum website. The conversation is full of form validation details and abandoned ideas, and she would like a clean start before she describes the gallery work.

The `/clear` command in Claude Code clears the conversation history to reset context. She types it in the Claude Code terminal:

```
/clear
```

With the history cleared, the discussion of the signup form is gone from the conversation, and Yuki can feed Claude the files relevant to the gallery and explain what she wants built. Notes that should apply to every conversation belong in CLAUDE.md, the file that Claude Code reads automatically, which holds things like coding standards and project-specific notes.